The monitoring board for a bus-tour itinerary writer shows no failures, and Farah takes that as proof that every Amazon Bedrock request is tied to the right tour operator. The code, however, uses the SDK client for the Claude API.

A clean error log proves nothing here. Attribution comes from the user profile ID, which identifies the end customer behind a request. The Claude API's SDK client puts that ID in the `anthropic-user-profile-id` header, and Amazon Bedrock doesn't read that header. A request carrying the ID only there isn't attributed, and an error can't be relied on to reveal it.

Farah should stop using that client with Bedrock and send the ID in the request body as a top-level `user_profile_id` field (for `Converse`, inside `additionalModelRequestFields`). The latest SDK client for `bedrock-mantle`, `AnthropicBedrockMantle` in Python, places it in the body when given the ID.